A one-page company profile for a pitch book is produced in Claude for Financial Services with `/one-pager`, the command for the strip-profile skill. An anonymous one-page teaser uses `/teaser` (skill: teaser), and a draft Confidential Information Memorandum (CIM) uses `/cim` (skill: cim-builder). Filling a pitch deck template with data falls to pitch-deck, and assembling a data pack from CIMs and filings falls to datapack-builder; these two skills are listed with no command. All five belong to Anthropic's investment-banking vertical plugin.